**Clean review versus troubled review: how a stakeholder summary changes**

In the commercial-legal plugin of Anthropic's claude-for-legal repository, the stakeholder-summary skill condenses a contract review for someone outside legal. It has a standard format and a variant for reviews that found 🔴 or 🟠 issues.

**What differs**

| | Standard format | Review has 🔴 or 🟠 issues |
|---|---|---|
| Verdict in the title line | READY TO SIGN, NEEDS CHANGES or BLOCKED | NEEDS CHANGES |
| Second paragraph | The catch, or a line such as "Clean agreement, no surprises, cleared to sign." | "here's what we're pushing back on and why" |
| Checklist | An action item if there is one, or "nothing — I'll route for signature" | "Nothing yet" until the contract is back from the counterparty, or a business decision |

The pushback paragraph states how many things legal is going back on, describes the main one in plain English, and gives a realistic assessment, such as "They'll probably agree" or "This might be a sticking point — will keep you posted." The business decision is modeled as: "If they won't budge on X, are you okay with Y, or do we walk?"

**What stays the same**

Serious findings do not earn extra length, and the summary is still two paragraphs. The exclusions also hold: Claude is told to avoid section numbers, quoted defined terms, "notwithstanding" and "indemnification," using "they cover us if" or "we cover them if" in place of the last. A colored-dot risk matrix appears only for a stakeholder who has specifically asked for one before. No disclaimer about legal advice is added, as the reader knows the sender.

Delivery follows the channel set in `~/.claude/plugins/config/claude-for-legal/commercial-legal/CLAUDE.md`. Email takes the format unchanged, and a Slack message stays under 150 words.